Prompt cache reads on Claude Platform are priced as a percentage of a model's base input price, and the percentage depends on the model. Claude Fable 5.2, Claude Mythos 5.2, Claude Fable 5.1, and Claude Mythos 5.1 charge 2.5%. Claude Opus 5.6, Claude Opus 5.5, Claude Sonnet 5.6, and Claude Sonnet 5.5 charge 5%. For the remaining models, a cache read costs 10% of base input. No single figure holds across the whole lineup.